**Is `{"behavior": "allow"}` enough for every tool in a PermissionRequest hook? I'm auto-approving AskUserQuestion and ExitPlanMode in Claude Code.**

For those two tools a bare allow is incomplete. When a Claude Code `PermissionRequest` hook approves a call to `AskUserQuestion` or `ExitPlanMode`, the `decision` object has to contain `updatedInput` as well as `behavior: "allow"`.

`updatedInput` is the field that supplies the tool's input parameters before execution, and it is valid only on an allow. Because it replaces the tool's entire input object, build it with all the fields the call should run with, including those you leave unchanged from `tool_input`. Claude Code evaluates the input you return against deny and ask rules.